Unusual and complex support tickets have their own benchmark in a Claude-based routing system: 80 percent routing accuracy or better. A team verifies this by collecting such tickets into a dedicated test set and measuring how many of them Claude routes correctly. The success criterion covering these challenging inputs is edge case handling, one of the standard criteria for routing tickets with a large language model.